# Configuration review: a third-party Claude Desktop deployment

A colleague asked for a review of the settings below, for a third-party (3P) deployment of Claude Desktop that doesn't use the Admin Console. The comments refer to what v19.39161.1 (2026-12-17) changed.

```text
builtinBrowserEnabled             on
allowedWorkspaceFolders           not set
coworkEgressAllowedHosts          lists hosts
disableConfigDeprecationWarnings  not set
sshHostProgramsPreinstalled       in use
marketplace: source               url
marketplace: manifestSha256       set
```

**Browser on, folders unlimited.** The release let Claude upload a file from the computer into a web page's upload field through the Code tab's built-in browser. Most uploads in Auto mode need no approval, even for files outside the session's folder. `allowedWorkspaceFolders` is the setting that restricts them, and it is missing here.

**Egress list.** Listed hosts plus no Admin Console triggered a warning from December 21, 2026, saying that commands in chats and tasks may stop connecting to older servers. New servers don't suppress it. Setting `disableConfigDeprecationWarnings` to `true` hides it until its last day.

**Preinstalled SSH programs.** When a host lacked the exact versions, Claude began using older ones from the folder that the administrator fills. Check that folder against the limits: Claude Code no more than ten versions older and no older than 2.1.347, and an SSH helper from the December 15, 2026 release or later.

**Pinned marketplace.** For marketplaces whose `source` is `url`, the Plugins page was improved to list all plugins at once, to download a plugin only when it's added or installed by policy, and to keep showing the rest when one is faulty. With `manifestSha256` set, every change to the plugin list requires an updated value. Otherwise people can't add plugins.